**During and after an engagement: two kinds of Zoom Contact Center data compared**

The Contact Center reference in the Zoom plugin, a partner-built Claude plugin, advises developers to distinguish near-real-time events from post-engagement reporting APIs. It gives this advice for requests to access in-progress chat messages or other live interaction internals. When an in-progress data surface is unavailable, the reference says to set expectations early and to design workflows around available lifecycle events and finalized engagement data. Events and recordings each come with their own common complaints.

| | Events | Recordings and transcripts |
|---|---|---|
| Common complaints | `contact_center.user_status_changed` or engagement events appear missing, or a documented event does not fire as expected in a given lifecycle | Recording rows exist but the media or transcript is unavailable, or a transcript download fails or its payload differs from expectations |
| Timing advice | Attach listeners before the channel or session starts | Retry with bounded backoff for newly completed engagements |
| What to verify | Event coverage for the specific channel and engagement phase, and that network or security layers are not blocking webhook deliveries | Recording duration and status, before any download attempt |
| Handling gaps | Add reconciliation logic | Handle not-ready and no-recording states explicitly, and keep fallback handling for empty or partial recording metadata |

Bounded backoff means waiting between retries while placing a limit on the retrying. In both columns the advice prepares the integration for incomplete data. On the event side, the reference warns against assuming that every state transition emits one event, and it recommends reconciliation logic in place of that assumption. For recordings, the existence of a row does not show that media or a transcript can be fetched.